**How do I decide which batches client to call in Java?**

*Hi all! I'm writing a little wrapper around Claude Message Batches and see two ways in. I'd love a simple rule for the branch.*

Branch on whether the batch needs a beta feature. If it does, the Claude Java SDK entry point is `client.beta().messages().batches()`. A batch with no beta feature can use `client.messages().batches()`.

One example is the `output-300k-2026-03-24` beta, which raises the `max_tokens` cap for batches to 300,000. A batch using it goes through the beta path and names the beta with `.addBeta("output-300k-2026-03-24")` on the outer `BatchCreateParams` builder. That beta works only on supported models, not Claude Opus 5.6 or Claude Sonnet 5.6. On the beta branch, import the params classes from `com.anthropic.models.beta.messages.batches`.